**I'm new to this. The Claude Desktop app shows as installed on our test machines. How do I know the Cowork deployment actually worked?**

An "installed" status isn't enough on its own. After deploying the Claude Desktop app for Claude Cowork, an administrator should verify three things. First, the VM (virtual machine) image downloads. Second, the app launches. Third, the user authenticates through SSO, your organization's single sign-on. These checks apply after deployment whether you pushed the installer through an MDM tool or let people self-install. Sit with one test user, open the app, and confirm each of the three before you treat the desktop rollout as finished.